There are two ways to get an Idira Secure Workload Access (SWA) JWT-SVID, the short-lived SPIFFE identity token, to the Anthropic SDK for Workload Identity Federation. Your code can fetch it through a token provider, or the SDK can read it from a file. A file carries a risk: whichever process reads it can act as your workload on the Claude API, so only the workload should have read permission. Keeping the file current, by fetching from the SWA Agent and rewriting it before the token expires, is the job of spiffe-helper.